HIPAA status for the code execution tool on Claude Platform is "Not eligible". The tool lets Claude run Bash commands and manipulate files in a sandboxed container during an API conversation, and the status applies to its endpoint, `/v1/messages` with the `code_execution` tool. The same endpoint and tool combination is also marked "Not eligible" for zero data retention, which is a separate data handling item.